**Beacon Security and Axonius**

Beacon Security and Axonius both offer Claude Compliance API integrations for Claude Enterprise. Beacon's Claude connector ingests activity and compliance data, normalizes and enriches it, and makes it available to security agents, SIEMs (security information and event management systems), data lakes and compliance archives. Axonius brings Claude Enterprise into the Axonius Asset Cloud, where directory and access artifacts are reconciled against other assets and exposures to surface coverage gaps, drift and identity risk.